One kind of change made outside Terraform to a Claude Managed Agents agent does not appear in the Terraform plan: swapping a particular predefined-agent entry for a different agent. The entry affected is `self`, one of two optional nested attributes, alongside `agent`, that a `predefined_agents` entry offers in the `anthropic_beta_agent` resource of Anthropic's Terraform provider. The limitation covers both places where the list occurs under `multiagent.multiagent_20261001`, namely `subagents.enabled` and `workflows.enabled`.

```terraform
multiagent = {
  multiagent_20261001 = {
    workflows = { enabled = { predefined_agents = [{ self = {} }] } }
  }
}
```